Months of workout check-ins pile up in a Java fitness-coaching app. The API has just produced a summary of them, and the developer wants the next request to carry that summary alone rather than the old check-ins too.

The app uses message threads (beta, header `message-threads-2026-08-12`) with compaction at a token threshold, which threads accept in one form on the Claude API, Claude Platform on AWS, and Claude in Microsoft Foundry. The SDK thread helper's own replay would include the earlier messages, so the developer handles this step:

1. Check that the `compaction` block's `content` is not `null`.
2. Start a new thread from `thread.params()`, with `messages` set to an `assistant` message that contains only the block.

If `stop_reason` is `"refusal"`, the helper takes back the messages given to that call, so include them in the next request.